**What executes an agent's tools inside the Vercel Sandbox**

An agent in the claude-quickstarts Vercel self-hosted sandbox demo can use `bash`, `read`, `write`, `edit`, `glob` and `grep`, and these tools act on the real filesystem of the Vercel Sandbox that holds its session. The six are the default toolset. The code serving them is `EnvironmentWorker.handleItem()` from the Anthropic TypeScript SDK, and the demo ships it as the runner file `runner/runner.mjs`.